Picture two vendors with twenty customers each, both passing Enterprise Frontier Safeguards (EFS) on to them. The first needs twenty profiles, plus one extra for every customer that serves Claude onward to customers of its own. The second, on Claude Platform, can manage with a single profile marked as non-promptable, adding a separate one only for each customer who must be eligible. Offering classification explains the gap: the first vendor's offering is promptable and the second's is non-promptable, and that label sets the user profile count.